After every security review, a project coordinator at a media company spends an afternoon pasting the worst findings from a report into new work items for developers. She would like the serious problems to reach the work queue without passing through her clipboard.

Rubrik Code Guardian, an AI code security service powered by Claude, includes a feature named remediation tickets. According to its Claude Marketplace listing, the feature turns confirmed critical issues into tracked tickets, so fixes move forward without manual copying. The description carries two conditions: the issues that become tickets are those that are confirmed and those that are critical. For the coordinator, the step it covers is the handoff between finding a serious vulnerability in the company's GitHub or Azure DevOps code and having a tracked item for its fix.